At a robotics startup, Sam has been pasting one shared provider API key into each engineer's shell profile so that Claude Code works. A laptop left on a train made him want a setup in which no laptop holds that key.

Claude apps gateway fits. It sits inside your network perimeter but doesn't treat individual developer laptops as trusted. Developers hold short-lived JWTs, which are sign-in tokens, instead of raw upstream keys, and the gateway host keeps the upstream credential.

The sign-in has two legs. Between the CLI and the gateway, it uses the RFC 8628 device grant. Between the gateway and the identity provider (IdP), the authorization-code exchange runs Proof Key for Code Exchange (PKCE) in the default configuration, so an intercepted IdP authorization code is useless. Sam should keep that default and set `oidc.use_pkce: false` only if his IdP rejects PKCE.